One channel is addressed in two ways over its life. At setup, the request identifies it by Slack's values, nested under `slack`. Afterward, a change to its Claude Tag settings must send the API's identifier and not Slack's. This excerpt of a channel shows both:

```json
{
  "type": "slack_channel",
  "id": "slch_011CZkZmRt4vNq8sHbYw2KdX",
  "slack": {
    "workspace_id": "T01ABCD2EFG",
    "channel_id": "C05HJKL6MNP"
  }
}
```

The API's identifier is the `id` field of the Claude Tag API (beta, Claude Enterprise only; it manages Claude in Slack). A `slack_workspace` has one too, in the form `slws_...`.